**Will this request be rejected or accepted?**

For Claude Haiku 5.5, invalid thinking can lead to a 400 error or to no error, and the same is true of Claude Fable 5.1, Claude Opus 5.5, and Claude Sonnet 5.5. You can see which by experiment on the Claude API. Add or alter the system prompt in a conversation that contains that model's thinking. Resend it to the same model, include the beta header `thinking-binding-controls-2026-08-01`, and omit `prefix_mismatch_behavior`. The block fails the prefix check, since its preceding content changed. Later requests may behave differently, so your code still needs to cover both outcomes.